The Tahoe Lead Removal Project selected Claude, according to Anthropic's case study, for its ability to process large volumes of technical content and to provide reliable analysis for stakeholder communications. Organizer Evan Dreyer compared it with alternatives he had tried: "When I tried other models, the quality was much lower, especially when it came to report creation. It wasn't even close."